An authorization server route is a route (a name plus an internal URL) in a Claude Enterprise MCP tunnel that carries OAuth sign-in through the tunnel. It's needed in two situations: the authorization server sits inside your network, or it has a source-IP allowlist that blocks Anthropic. Apart from the authorization server, when sign-in needs it, the only servers to route to are MCP servers that require OAuth.